**Switched to the native Claude Code install. How do I clean out the npm stuff?**

Two npm-based Claude Code installs can exist, and each is removed differently. Uninstall the npm global install with:

```bash
npm uninstall -g @anthropic-ai/claude-code
```

The legacy local npm install is a folder that you delete. On macOS or Linux:

```bash
rm -rf ~/.claude/local
```

In Windows PowerShell:

```powershell
Remove-Item -Recurse -Force "$env:USERPROFILE\.claude\local"
```

Keeping only the native install avoids the version mismatches that multiple installations can cause. If `npm uninstall -g` fails with a permission error on macOS or Linux, put `~/.local/bin` first in your PATH so that the shell finds the native `claude` before the npm one.